**Q: A 60-word script is 30 seconds of speech, so on Seedance 2.0 that's always two segments, isn't it?**

Not always, because sentence boundaries decide where the cuts fall. The QuickDesign skill (quickdesign plugin, anthropics/claude-plugins-community) works through this exact case at about 2 words per second. Splitting the 60 words at a sentence boundary gives a first segment of 28 words, or 14s (560 credits), and a second of 32 words. That second segment would need 16s, which exceeds the 15-second limit, so it is re-split into two segments of 16 words, each 8s (320 credits). The total is 14s + 8s + 8s = 30s for 1200 credits. Rounding each of the three segments to 15s would cost 1800 credits, so tight durations save 600.